# Troubleshooting: a Claude API agent uses far more input tokens than its user messages explain

**Symptom.** User turns are short, yet the input token count for a tool-using agent is large.

**Check 1: Does your count include the fixed parts?** Counting only `messages` misses the system prompt and the tool definitions. In the Anthropic Python SDK, `client.messages.count_tokens` accepts both, and its `input_tokens` value then covers all three. In this snippet the capitalized names hold your own model ID, prompt and tool list, and `messages` holds your conversation.

```python
count = client.messages.count_tokens(
    model=MODEL, system=SYSTEM_PROMPT, tools=TOOLS, messages=messages
).input_tokens
```

**Check 2: Is the prompt or the tool list the heavy part?** Measure before trimming. In the Claude Cookbook's Cost Optimization guide (August 9, 2026), a claims agent's system prompt and tools totaled 13,027 tokens. Its 12 tool definitions took up 3,342 characters of JSON, against 30,395 characters for a system prompt that embedded a whole underwriting manual.

**Check 3: Can reference text be served in pieces?** That agent's code includes a handler for a tool called `read_manual`, which returns a single section of the Markdown manual. A query can be a section number ('6', '5.2') or a word from a section title. When nothing matches, the handler answers "No matching section" and lists the top-level section headings.

**Check 4: Do tool results return whole records?** The claims agent reads from one wide data row per claim but lets each tool expose only its own columns, listed in a tuple:

```python
import json

_HIST_COLS = ("policyholder_id", "prior_claims_12mo", "prior_claims_5yr",
              "tenure_years", "on_watch_list")

def project(row, cols):
    return json.dumps({k: row.get(k, "") for k in cols})
```

Here a missing column becomes an empty string, and every column outside the tuple stays out of the result.